Databases and container services, along with infrastructure for AI development provided through Amazon Bedrock, all come from one cloud provider in the setup behind a conversational answer engine. The provider is AWS (Amazon Web Services), and the company whose infrastructure is built on it is Perplexity, as Anthropic's customer story about Perplexity's use of Claude models reports.